Lowering costs is the goal for a freelance developer maintaining a sports commentary bot on Claude through Vertex AI. Her requests contain five tool definitions that never change, a fixed style guide in the system prompt, and a live score line that updates constantly. She wants to know which parts are worth storing for reuse.

Prompt caching, which lets Claude process content once and read it back on later requests, pays off most when identical tool schemas, system prompts or message histories are sent repeatedly. Her tool schemas (the definitions of the tools Claude may use) and her style guide stay stable across many requests, which makes them ideal candidates for a `cache_control` marker.

The score line is a poor candidate. Dynamic content that changes frequently won't benefit, because the cache matches only identical content and any change produces a fresh entry.